A media agency buys its cloud services from Google while its staff write in Word and build decks in PowerPoint. Kenji, the systems administrator, has watched colleagues paste text between their documents and a home-made internal chat page, and he wants Claude inside the Office apps instead.

Claude's Office add-ins (Claude for M365) support this through the Vertex AI direct connection path. The add-in authenticates through Google OAuth and calls Google Cloud Vertex AI directly. Kenji needs a Google Cloud project with the Vertex AI API enabled and with Claude model access. He also needs a Google OAuth client configured with the add-in's redirect URI. Google handling this authentication does not remove the requirement common to all paths: Microsoft 365 with Entra ID is still needed for admin consent and token issuance.